**`outputConfig.effort`, `OutputConfig.Effort`, `maxTokens` and `MaxTokens`**

These four identifiers are SDK spellings of two Claude API settings used with Claude Opus 5.6. Effort (`output_config.effort`) is the main control over how much the model thinks, and `max_tokens` is the output limit, which thinking also counts toward.

| SDK | Effort | Output limit |
| --- | --- | --- |
| Java | `outputConfig.effort` | `maxTokens` |
| PHP | `outputConfig.effort` | `maxTokens` |
| C# | `OutputConfig.Effort` | `MaxTokens` |
| Go | `OutputConfig.Effort` | `MaxTokens` |

Java and PHP share one pair of names, while C# and Go share the other.